**Header names that a Claude Tag `bearer` credential can't use**

*Can I set `Host` or a proxy header through a bearer credential? Also, do `X-Key` and `x-key` count as separate headers?*

Neither works. A `bearer` credential in the Claude Tag API (beta, Claude Enterprise organizations only) adds HTTP headers to Claude's request, but these names are off limits: `Connection`, `Content-Length`, `Host`, `Keep-Alive`, `TE`, `Trailer`, `Transfer-Encoding` and `Upgrade`. The ban also covers every name beginning with `Proxy-`.

As for capitalization, the API disregards case when it compares names, so `X-Key` and `x-key` are the same header. One credential can't list a name twice, which means including both spellings is a repeat and isn't allowed.